**I'm new to purchasing and got a quote with half the required fields missing. Can Claude for Manufacturing help me ask the supplier to redo it?**

It drafts the request, and you send it. For a bid marked `off_format` (a mandated field missing or in another shape), the `supplier-quote-request` skill has Claude write a restatement request that names the missing fields and asks for the bid in the quote package's format. The draft sits between these markers, with `HELD` as the alternative to `SENDABLE`:

```
=== SUPPLIER EMAIL — SENDABLE — <supplier> ===
=== END ===
```

The skill's outbound check applies, so the email must say nothing about other bids. When the supplier restates, the new bid gets a new `bid_ref` that `supersedes` the old one.